AWS Continuum is a plugin listed on the Claude marketplace, at claude.com/marketplace/plugins/aws-continuum. Its listing describes four kinds of work on security risks: discovering them, prioritizing them, validating them, and remediating them. That work spans the software development lifecycle, and users carry it out directly from their coding agent.